With earnings season close, a portfolio manager at Balyasny Asset Management needs more than a conversation that summarizes documents; she needs finished preparation she can review. The firm's internal agent platform, BAMAgent, is meant for that. Chief AI Officer Charlie Flanagan told Anthropic in an interview published September 17, 2026 that BAMAgent is the next step beyond the firm's chat platform, doing multi-step research and analysis that can run for hours or days with agents working in parallel. It can build and maintain a company research package, prepare for an earnings or macro event, or turn new evidence into financial scenarios. The agent plans the work, uses approved internal systems, runs the analysis, checks its intermediate outputs, and returns a research artifact, model or decision-support package for a person to review.